A smart-greenhouse controller lets Claude read a forecast page and query a humidity sensor. Its loop sees an unfinished web request in a response, treats the turn as paused, and sends the response straight back without ever reading the sensor.

The loop should branch on `stop_reason`. Whenever a Claude API response leaves a client `tool_use` block waiting, meaning a call that your own code has to run, the value is `tool_use`. It is never `pause_turn` in that state, even if an unexecuted `server_tool_use` block for web fetch sits beside the sensor call. To continue, the controller reads the sensor, adds the response to `messages` as an `assistant` message, and follows it with a new user message holding a `tool_result` block for each client call. Re-sending content as-is belongs to `pause_turn` responses.